**`SELF_HOSTED_AGENT_PROXY_LISTEN_ADDR` and `SELF_HOSTED_AGENT_PROXY_HEALTH_ADDR`**

These two environment variables set the addresses of Claude Code's self-hosted Agent Proxy (public beta). `SELF_HOSTED_AGENT_PROXY_LISTEN_ADDR` configures the listener that self-hosted runners connect to, and the standard systemd unit for a Linux VM sets it to `:8443`. `SELF_HOSTED_AGENT_PROXY_HEALTH_ADDR` configures the health endpoint, which that unit places at `127.0.0.1:8081`. Change the unit's paths or port if yours differ.

```ini
Environment=SELF_HOSTED_AGENT_PROXY_LISTEN_ADDR=:8443
Environment=SELF_HOSTED_AGENT_PROXY_HEALTH_ADDR=127.0.0.1:8081
```